Access to Claude Models on Google Cloud (Anthropic managed) comes packaged in three cumulative levels, so moving up a level keeps every permission from the one below. The narrowest of these predefined Google Cloud IAM roles is Claude Viewer, with the ID `roles/claude.viewer`. Claude User sits in the middle as `roles/claude.user`. At the top is Claude Admin, identified as `roles/claude.admin`.